**The `models.pricing` JSON block in Claude Desktop**

`models.pricing` was the JSON form of the model pricing keys in Claude Desktop v1.37937.0 (2026-08-25), meant for non-MDM users or Bootstrap (remote configuration). It held `enabled`, a boolean, `multiplier`, a number, and `models`, an array. Each array entry had a string `name` and four numeric rates per Mtok (million tokens), covering input, output, cache reads and cache writes.

```json
{
  "models": {
    "pricing": {
      "enabled": "<boolean>",
      "multiplier": "<number>",
      "models": [
        {
          "name": "<string>",
          "inputPerMtok": "<number>",
          "outputPerMtok": "<number>",
          "cacheReadPerMtok": "<number>",
          "cacheWritePerMtok": "<number>"
        }
      ]
    }
  }
}
```